A federation rule in Claude Workload Identity Federation (WIF) maps matching tokens from a registered issuer to an Anthropic service account. For Kubernetes, its `match` block checks the service account's `sub` claim and the audience set on the projected token:

```json
{
  "name": "onprem-inference",
  "issuer_id": "fdis_...",
  "match": {
    "subject_prefix": "system:serviceaccount:inference:inference-worker",
    "audience": "https://api.anthropic.com"
  },
  "target": {
    "type": "service_account",
    "service_account_id": "svac_..."
  },
  "workspace_id": "wrkspc_...",
  "oauth_scope": "workspace:developer",
  "token_lifetime_seconds": 3600
}
```

Put the rule's `fdrl_...` ID in the pod's `ANTHROPIC_FEDERATION_RULE_ID` environment variable.